A novelist's continuity checker loads an entire trilogy into one conversation. Late in the session its expert consultations fail, and a tester blames the cap of three consultations that the team configured.

The error code settles it. The checker uses the advisor tool (beta, Messages API), where an executor model asks an advisor model for guidance, and the advisor reads the conversation transcript. `prompt_too_long` means that transcript exceeded the advisor model's context window. `max_uses_exceeded` means the turn reached the `max_uses` cap in the tool definition, and any further advisor call in the same turn gets that error too.

```json
{
  "type": "advisor_20260301",
  "name": "advisor",
  "model": "claude-opus-5-6",
  "max_uses": 3
}
```

Both codes arrive as the `error_code` of an `advisor_tool_result_error`. The request does not fail, and the executor keeps working without further advice.